**Q: I've used lesson plans where half the page was emphasized and I couldn't tell what mattered. What does Anthropic's `k12-lesson-plan-creation` skill say about emphasis?**

The skill's output contract, in the GitHub repository anthropics/k12-teacher-skills, instructs Claude to highlight only the few moments a teacher must not miss. It gives three kinds of example. One is a warning, such as "do not resolve the debate yet". Another is a collect-before-moving-on, and the third is the one make-or-break move of a phase. The contract states its reason directly: "A page where everything is emphasized highlights nothing." The rule is among the brevity requirements that apply to every document in the package.